**The Add button on a plugin in Claude Desktop**

**Add**, shown after opening a plugin, installs that plugin in Claude Desktop for Claude for Government. The steps for an administrator-provided plugin are to go to **Plugins** in the sidebar, open the plugin, and click **Add**. A plugin is a package of capabilities for Claude, such as skills, slash commands, sub-agents, and hooks. On versions earlier than 18.57950.0, the sidebar item is named **Customize** instead.